Yardi Matrix, a real estate plugin in the Claude marketplace, is presented as a way to get answers by asking questions. According to its listing, users can ask straightforward questions on three subjects, namely properties, markets and portfolios, and get the answers they need from Yardi Matrix. The plugin is added to Claude from its page on claude.com.